Wanting three colleagues to see the case files, an engineer at a karaoke-playlist service drafts two changes: edit the stack that created the bucket, and grant `s3:*` on everything inside it.

Neither change is right for an Amazon S3 bucket used as customer-owned storage under Enterprise Frontier Safeguards (EFS, in beta). Team access comes from permissions that you add to your own users' IAM policies, and nothing that the Claude Console's setup file creates needs to change.

The grant should also be narrow. Keep S3 access to `transcripts/` and the review prefixes, which are:

- `review-cases/`
- `review-responses/`
- `review-summaries/`
- `review-notices/`

Those prefixes hold the Transcripts, the Safety Case files, and your team's responses. Don't grant S3 access to any other prefix in the bucket.